When a cook follows a recipe, both the ingredients and the steps are known exactly before cooking starts. Some Claude applications are organized the same way. The problem, or set of problems, is already understood, so the developer defines the series of calls to Claude beforehand. This recipe-like architectural pattern is called a workflow.